**My manager wants the maturity level of keep-tail compaction for a planning doc. Is it stable on at least one platform?**

Write down "beta" for all of them. Keep-tail compaction, which summarizes a conversation's older turns and sends the latest turns word for word after the summary, is in beta on the Claude API, Amazon Bedrock, Amazon Bedrock (bedrock-runtime), Claude Platform on AWS, Google Cloud (Google managed) and Microsoft Foundry. It also runs only on select models, and the list depends on the platform.

You opt in with the beta header `compact-2026-09-04` (on bedrock-runtime, the beta goes in the InvokeModel request body). Beta headers give access to experimental features and new model capabilities before those become part of the standard API.